# Triage tree: routing a customer through Enterprise Frontier Safeguards onboarding

A platform that serves Claude to its customers can sort each request for Enterprise Frontier Safeguards (EFS) by asking these questions in order.

**1. Did Anthropic tell you that your customers apply directly?**
- Yes: follow the flow for a customer who applies to Anthropic. It takes the place of the eligibility check, the creation and marking of the user profile, and the wait for approval. The eligibility list and the matching script aren't needed.
- No: continue with the standard flow below.

**2. Does the customer have a direct agreement with you?**
- No: they can't be eligible. Treat them as a customer without EFS.
- Yes: continue.

**3. Do you have criteria that Anthropic approved in writing?**
- Yes: apply them first, ahead of Anthropic's eligibility list.
- No: go to the list.

**4. Is the customer on the eligibility list?**
- Yes: they are eligible and you can mark their user profile. They have nothing to complete with Anthropic.
- No: ask your Anthropic account team, and treat them as a customer without EFS until Anthropic approves them.

**5. After marking, is the profile's `programs.efs.status` equal to `rejected`?**
- Yes: EFS was declined or withdrawn. The customer is one without EFS, and marking the profile again won't alter that.
- No: carry on with the approval step, acting on the status that the profile reports.

**6. Does the customer hold their own key and bucket?**
- Yes: setting up that bucket and key comes next, after the approval step.